**Capturing the relay credential when creating an MCP tunnel**

A platform engineer scripts the setup of tunnels to his team's MCP (Model Context Protocol) servers in PHP. His script creates each tunnel and keeps only its identifier, and he wants to know where the relay's credential comes from.

MCP tunnels are a beta feature, and version 0.53.0 of the Anthropic PHP SDK (2026-09-30) made two changes to them. The response to creating a tunnel began returning the relay `token`, which is a one-time value. The Tunnel object also gained a `transport` object, which is read-only.

With 0.53.0 or later, the script should take `token` from the create response at the moment the tunnel is made and keep it, since discarding that response throws away a one-time value. It can read `transport` from a Tunnel, but it cannot set it.